Whose group handles billing work, and who is in the tracker at all? A customer support lead faces these questions when he needs to pass a problem to engineering. The company uses Linear, and he does not know its groups or people well.

The Linear connector for Claude includes four tools for this kind of lookup, in two matching pairs. For teams, `list_teams` lists them and `get_team` retrieves one. For users, `list_users` lists them and `get_user` retrieves one.

These tools sit in the same connector as `create_issue` and `update_issue`, and its Claude marketplace listing names coordinating development tasks and managing team workflows in Linear with natural language among its uses. The support lead can add the connector from that listing on claude.com with the "Add to Claude" option.